**Q: We're scoping a Zoom Contact Center integration and haven't picked a plan yet. What request rates should I plan around for each?**

The rate-limits reference in the Zoom Plugin, a partner-built Claude plugin in Anthropic's knowledge-work-plugins repository, lists Zoom Contact Center API limits for Pro and Business+ accounts. Zoom groups endpoints into categories, and each category has its own rate. Light endpoints allow 20/sec on Pro or 40/sec on Business+. Medium endpoints allow 10/sec on Pro or 20/sec on Business+. Heavy endpoints allow 5/sec with 15,000/day on Pro, or 10/sec with 30,000/day on Business+. One condition applies to those daily figures: the Heavy daily limit is shared with Resource-Intensive APIs, so requests of either kind count against the same 15,000 or 30,000.